A tutoring app may want its conversation summaries to record which topics the student has mastered. Writing that direction removes the Claude API's own summarization prompt in its entirety, so the app's wording also needs to request text only and no tool call. Leaving the value blank changes nothing, because blank counts as absent. The setting that behaves this way is `instructions`, part of on-demand compaction (beta `compact-2026-09-04`).